To stop a specific tool in a Claude Agent SDK session that otherwise approves calls without prompting, use a deny rule, an `ask` rule that applies to the call, or a hook. All three are checked earlier in the evaluation order than the permission mode, which is why they can block a tool even under `bypassPermissions`. That mode leaves the cross-session messaging safeguards active too.